Consider a developer whose organization pays Anthropic directly, using either prepaid credits or invoiced billing, and whose users for the most part are Claude Platform customers who have a Claude organization of their own. The first trait meets the payment requirement for letting customers cover their Claude API usage in the product, and the second makes the product a good fit. The feature suited to this developer is Linked billing, available in beta.